A team using the Claude API to summarize product manuals wants statements in each summary that trace back to the manuals, with nothing made up. Two practices address this risk of hallucination. The response can be built on passages reproduced word for word, and each claim can be checked against a reference that backs it. These are the techniques of grounding responses in direct quotes and verifying claims with citations.